`/plugin uninstall` changed how it handled project-scoped plugins in Claude Code 2.1.71, released March 7, 2026. The command began disabling such plugins in `.claude/settings.local.json` and stopped modifying `.claude/settings.json`. The purpose was to keep one person's uninstall from affecting teammates.

```
/plugin uninstall
```